**A quick test before accepting a plan**

Elif knows her volunteer-scheduling app inside out. She asked Claude Code for a small change to the signup form, and a plan is now waiting for approval. Skimming it, she notices that the validation file she expected to see isn't mentioned.

That is the check worth making in Plan Mode, the Claude Code mode that researches a request and returns a plan without editing source files. Before accepting, look at whether the plan names the files you expected. When it doesn't, tell Claude what it missed and read the new plan. Elif holds off on accepting, writes that the plan leaves out the form's validation file, and goes through the revised plan that Claude returns.